"Contiguous window" describes the set of `thinking` blocks that a replayed Claude API conversation may keep under preserved thinking, which applies to Claude Fable 5.1 and 5.2, Claude Mythos 5.1 and 5.2, Opus 5.5+, Sonnet 5.5+ and Claude Haiku 5.5. The kept blocks must form an unbroken run of the original sequence. Blocks can be dropped from the front, from the back, or from both ends. Removing one from the middle, or changing the order, makes the block after the gap fail.